A script bundled with a custom skill needs a path that resolves wherever the skill is installed. Claude Code and Cowork handle this by substituting the skill's folder into the `SKILL.md` text at the moment the skill loads. What they substitute looks like an environment variable but isn't one: it is a text placeholder named `${CLAUDE_SKILL_DIR}`. An instruction step in a brand guidelines skill uses it this way:

```markdown
4. Before you finish, run `python3 ${CLAUDE_SKILL_DIR}/scripts/check_contrast.py` on any color pairs you chose.
```